After noticing how often she opens Claude late in the evening, a bookkeeper named Aiko sets a kitchen timer to remind herself to step away. She wonders whether the app has its own setting.

Claude has quiet hours and break reminders, which are set in Settings > Wellbeing. In the older Settings layout, she opens her monthly recap, the summary of her Claude usage, and clicks "Set quiet hours and breaks" below the daily activity chart.

The recap also contains a shortcut named "Decide when Claude is off," which leads to quiet hours and break reminders. That shortcut appears on iOS and Android, and on the web only in the older Settings layout. The routes through the recap depend on having one: it appears only with memory on, on Free, Pro, Max, and Ultra plans, not Team or Enterprise.